Create Workspace Member is a Claude API endpoint, grouped with the beta organization endpoints, that adds a user to a Workspace and gives that user a role there. A Workspace Member is a user who belongs to a particular Workspace. The endpoint uses the HTTP POST method on this path:

```
POST /v1/organizations/workspaces/{workspace_id}/members
```

The `{workspace_id}` segment names the Workspace that gains the member, and the request states which user joins and in what role.